**Code review: chunk selection and prompt assembly in a Python RAG app for Claude**

The submitted Python handles the end of a retrieval-augmented generation (RAG) pipeline, where the best document chunk is chosen and sent to Claude. Its test values come from the Claude Academy example, in which an imaginary embedding model scores each text on medicine and on software engineering.

```python
similarity = {"Software Engineering": 0.983, "Medical Research": 0.398}
distance = {name: 1 - s for name, s in similarity.items()}
best = max(distance, key=distance.get)
prompt = question
```

**Comment 1: the distance formula is right, the selection is reversed.** Cosine similarity runs from -1 (opposite directions, very different) through 0.0 (perpendicular, unrelated) to 1.0 (same direction, very similar). Subtracting it from 1 gives cosine distance, where 0.0 is very similar, 1.0 is perpendicular and 2.0 is completely opposite. The user asked about the software engineering department, so the chunk scoring 0.983 should win over the one scoring 0.398. Their distances are 0.017 and 0.602, so `max` returns Medical Research. Use `min`.

**Comment 2: the retrieved chunk never reaches Claude.** The last RAG step joins the question and the most relevant chunk in a single prompt: an instruction, the question in `<user_question>` tags and the chunk in `<report>` tags.

Revised version, where `chunks` maps each section name to its text:

```python
best = min(distance, key=distance.get)
prompt = f"""Answer the user's question about the financial document.

<user_question>
{question}
</user_question>

<report>
{chunks[best]}
</report>"""
```